**MCP approval and timeout keys: `mcpPersistentAlwaysAllowEnabled` and related settings**

`mcpPersistentAlwaysAllowEnabled` is the managed-configuration key named "Allow persistent tool approvals" in Claude Desktop on 3P, the third-party deployment of the desktop app. `mcpWriteToolsAlwaysAllowEnabled` is named "Allow persistent approvals for write tools", `mcpScheduledTaskApprovalLifetimeDays` is named "Scheduled-task tool approval lifetime", and `mcpToolTimeoutSec` is named "MCP tool call timeout". MCP stands for Model Context Protocol. The four keys belong to the Connectors category, and all of them also work with the Admin Console.